Constant approval prompts slow down a property manager who delegates routine document work to Claude. He would like fewer interruptions, but he worries that a looser setting could let a lease get deleted or shared without his say.

Claude Cowork has a permissions model that he can adjust in two places: for each chat, or in his settings. One of its modes is called "Act without asking." According to Anthropic's Claude Cowork product guide, even in that mode Claude Cowork asks for confirmation before sensitive actions like downloads, deletions, and sharing changes. Both of his worries, deletion and sharing, appear on that list. The guide recommends reviewing the permissions model the first time a user opens Claude Cowork.